The model picks each tool call in a self-hosted Claude Managed Agents session, so a caller named in the call's token has not necessarily approved it. What the token can tell an MCP server or gateway is who created the session. That information is available with single sign-on, in the signed JWT that accompanies a tool call, though some tokens lack it. A receiver finds it in the `actor_sub` and `actor_iss` claims.